**Q: We just rolled out Claude Code at work and a couple of people are stuck at login. One is on the wrong account, and another doesn't even see the enterprise sign-in choice. What should they try first?**

Three fixes are the most common for Claude Code login issues. The person on the wrong account should switch accounts by running these two commands in order:

```
/logout
/login
```

The person who is missing the enterprise auth option should update Claude Code:

```
claude update
```

After updating, they should restart the terminal. If these steps don't resolve the problem, point them to Claude Code's authentication troubleshooting guidance.